Sofia is a cloud engineer at a retailer that reaches Claude through AWS. A teammate handed her a removal command that points at `api.anthropic.com` with a bearer token, but what she has in her shell is AWS credentials, a region and a workspace ID.

On Claude Platform on AWS, the beta Delete External Key endpoint is called at a regional AWS host with a request signed by AWS SigV4:

```bash
curl https://aws-external-anthropic.$AWS_REGION.api.aws/v1/organizations/external_keys/$EXTERNAL_KEY_ID \
    -X DELETE \
    -H 'anthropic-version: 2026-10-21' \
    --aws-sigv4 "aws:amz:$AWS_REGION:aws-external-anthropic" \
    --user "$AWS_ACCESS_KEY_ID:$AWS_SECRET_ACCESS_KEY" \
    -H "x-amz-security-token: $AWS_SESSION_TOKEN" \
    -H "anthropic-workspace-id: $ANTHROPIC_AWS_WORKSPACE_ID"
```

The access key ID and secret go in `--user`, the session token goes in `x-amz-security-token`, and the `anthropic-workspace-id` header carries the workspace ID. The region appears in both the host and the signing string. The call deletes the external key config named by `EXTERNAL_KEY_ID` and is rejected if any workspace still references it.